The cold-start-interview component is the part of the Commercial Legal plugin for Claude that is meant for first use of the plugin. It runs an interview to learn the user's commercial contracts practice, and it then writes the team practice profile. Later adjustments to single items in that profile can be made through a separate component, customize, without repeating the interview.